Launch morning for an airline rebooking assistant's faster Claude API setup has arrived, and the dashboard's average response time looks fine. The speed project, though, was judged on a high percentile, the slow requests that leave travelers waiting. A measured latency search, which weighs many speed changes on an eval and reports seconds at a chosen percentile, has one step left after cutover: check the production timing logs at that same percentile. For the rebooking assistant, this means pulling the post-switch timings and reading them at the percentile used during the search, not at the dashboard's average. The figure from live traffic is then the same measure as the seconds shown in the hand-over for the chosen result, so the two can be compared directly.